Once suppliers have returned their bids, a manufacturing buyer needs them in one form, compared, and handed back for a choice. Claude for Manufacturing handles this in three steps of its supplier-quote-request skill. Each returned bid is ingested into the record shape set out in `shared/contracts/supplier-bid.md` (step 11), code produces the comparison from those records (step 12), and Claude recommends and then records what the buyer decides (step 13). The instructions for all three are in the skill's reference file `bid-comparison.md`.